**An MCP server with an empty resource list in Claude Code**

A connected MCP server can show no resources in Claude Code's `@` menu or in the resource list tool's output even though it does offer some. This happens when everything it offers is a page intended for a host application to render, not material for Claude to read. Such entries are hidden from both places, although a read that gives the URI directly succeeds. You can recognize them by a `ui://` URI or by the media type `text/html;profile=mcp-app`, and their name is MCP Apps UI resources.